Access to a single environment's work queue, plus the sessions of that environment, is the scope of the credential that a polling worker carries in self-hosted Claude Managed Agents. Whether the worker is started as an `ant beta:worker` command or written as an SDK worker, it authenticates to your server this way when it collects tool work to run in your sandboxes. The credential is the environment key, distinct from the server API key that applications hold and the inference credential that the server holds.